Priya, a backend developer at a logistics firm, wrote a small script that should run every time her Python agent saves a file. She registered it in `.claude/settings.local.json`, but the agent writes files and the script never fires. Her options contain `setting_sources=["project"]`.

The script is a hook, which the Claude Agent SDK runs automatically before or after specific tool calls. When `setting_sources` is set in `ClaudeAgentOptions`, hooks in `.claude/settings.local.json` load only if the list includes `"local"`. The Claude Cookbook's chief of staff agent (published September 12, 2025) lists both sources for this reason:

```python
options = ClaudeAgentOptions(
    model="claude-opus-5-5",
    cwd="chief_of_staff_agent",
    allowed_tools=["Bash", "Write", "Edit", "MultiEdit"],
    setting_sources=["project", "local"],
)
```

Since claude-agent-sdk 0.2, leaving the option unset loads every source, including her personal `~/.claude` settings, so the explicit list gives Priya more control.